# Questions and Answers on Reviewing an Interactive Slash Command

These answers draw on the command-development skill in Anthropic's plugin-dev plugin (repository anthropics/claude-plugins-official), which covers Claude Code slash commands that gather input with the AskUserQuestion tool.

**What does the frontmatter of such a command look like?**
The skill's real-world example, taken from the multi-agent-swarm plugin, declares `description: Launch multi-agent swarm` and `allowed-tools: AskUserQuestion, Read, Write, Bash`.

**How can a reviewer tell that a question is well written?**
It is specific and makes sense on its own. The skill contrasts "Which database?" with the vague "Choose option?". Headers stay within 12 characters, and descriptions run 1-2 sentences while covering pros and cons, so that the user can make an informed choice.

**How many options belong in a question?**
The guidance is 2-4. Labels should be specific and clear, each description should say what the option does and show its trade-offs, and every option should receive the same level of detail.

**What should be checked about the sequence?**
A reviewer looks for a logical order in which later questions build on earlier answers. Related questions belong together, unneeded ones should be removed, and the user should be shown their progress through the flow.

**What should the user be told along the way?**
The command should set expectations, explain why it is asking, and point to recommended defaults.

**What happens before the command acts?**
It should summarize the actions for confirmation before executing them. The skill also says to let the user cancel or restart.